**Writing up a Claude API cost report. Dollars, percentages or just rankings?**

The evidence picks the unit for each savings ceiling (the most a lever could save):

| What you have | Quote the ceiling as |
|---|---|
| Usage and cost reports | A dollar range, labeled `measured` |
| App-side `usage` logs, or only a bill total the user reported | A percentage of the current bill |
| Neither, only the code | Relative buckets ("largest / medium / small") or an order-of-magnitude band, with no specific figures |

In the middle tier, dollars may appear only as a parenthetical beside the percentage. The three tiers exist so that a reader can tell an estimate from a measurement by how it is written.